A podcast platform creates a session per episode to produce show notes. Each job makes two API calls, one to create the session and one to state the goal, and the developer wants a single call. Her first attempt bundles two goals, notes and a transcript summary, and creation fails with a 400.

Claude Managed Agents (beta) allows the single round trip. Pass one `user.define_outcome` event, which sets a task and grading rubric, in the session's `initial_events` array. The event and its rules are unchanged. In the Python SDK:

```python
session = client.beta.sessions.create(
    agent=AGENT_ID,
    environment_id=ENVIRONMENT_ID,
    initial_events=[
        {
            "type": "user.define_outcome",
            "description": "Write show notes for episode 42",
            "rubric": {"type": "text", "content": RUBRIC_MD},
        }
    ],
)
```

Two mistakes reject the entire create with a 400: more than one `user.define_outcome` in the array, or one lacking a `rubric`. She hit the first.